**Review my draft: I trimmed the PKCE line**

*Editing `/.well-known/oauth-authorization-server` for split metadata on a Claude Enterprise MCP tunnel. I changed the hosts and dropped `code_challenge_methods_supported`. OK?*

Put it back with `S256` in it. Split metadata gives Claude one hostname and browsers another, so check each URL by its caller. The `issuer`, token endpoint, and registration endpoint use the tunnel hostname of the authorization server's route. The `authorization_endpoint` needs a hostname that browsers can reach. This excerpt uses a route named `auth`:

```json
{
  "issuer": "https://auth.abc123.tunnel.anthropic.com",
  "authorization_endpoint": "https://sso.example.corp/authorize",
  "token_endpoint": "https://auth.abc123.tunnel.anthropic.com/oauth/token",
  "registration_endpoint": "https://auth.abc123.tunnel.anthropic.com/oauth/register",
  "code_challenge_methods_supported": ["S256"]
}
```